**Q: New to this. If I run `claude --bg` or type a task into `claude agents`, what permission mode does the new session start in?**

It starts in the same permission mode that a new `claude` session in that directory would use. This holds for Claude Code background sessions launched with `claude --bg` and for those dispatched from agent view (a research preview) when you started `claude agents` in a shell.

The exception is an agent view opened with dispatch defaults, which are flags that set defaults for every session you dispatch from that view. For example, this makes dispatched sessions start in plan mode:

```bash
claude agents --permission-mode plan
```

An agent view opened by pressing `←` inside a session follows different rules for choosing the mode.